**Q: I'm new to this. When Reg Monitor checks a new rule against our policies and comes back with "aligned" or "gap", how much weight should I put on that?**

Treat either result as a first pass. In Reg Monitor, the Managed Agent template for regulatory feeds in Anthropic's claude-for-legal repository, the policy gap check compares new regulatory text against the team's policy library using heuristics. Its README states that this is not a legal assessment of whether the rule applies. A "gap" result is a lead for a lawyer to evaluate. An "aligned" result does not certify compliance. The check runs on always-material items, and a lawyer decides whether a regulatory change requires action and who owns the response.